A hardware team is putting Zoom meetings on a wall-mounted screen that has no web browser, so the usual redirect to a sign-in page cannot happen on it. The zoom-oauth skill in the partner-built Zoom plugin (anthropics/knowledge-work-plugins) covers this case with Device Authorization, also called the Device Flow. It is meant for devices without browsers, and the skill gives Meeting SDK apps as an example.

One prerequisite comes before any request is made. The team must enable the setting "Use App on Device", which is found under Features > Embed > Enable Meeting SDK. After that, the flow runs in three steps: the device requests a device code, the user signs in and allows the app at a verification address, and the device polls Zoom for a token.